Two setups sit side by side at a board-game publisher: a rules-answering app built on the Claude API, and a Claude Enterprise plan for staff. The cloud lead wants Claude data encrypted under the company's own AWS KMS keys and needs to know how far each key reaches.

Customer-managed encryption keys (CMEK) provide this, and their reach depends on the product. On Claude Platform, the workspace is the unit: an Organization Admin adds the key in the Claude Console, verifies it, and attaches it to one particular workspace. On Claude Enterprise, the unit is the entire organization, which accepts exactly one key, so departments can't each have their own.

Both choices are permanent. A key attached to a workspace or added to an Enterprise organization can't be removed or replaced, and Anthropic can't recover the protected data if the key is deleted.